Halfway through a review, an associate advisor mentions that the firm's other system also tracks this family. Later he notices it shows a different account balance. He wonders whether a footnote would cover the mismatch.

According to the portfolio-rebalance-review skill in Anthropic's Claude for Financial Advisors plugin, it would not. The skill routes holdings and performance to one system, the book of record the advisor named, and that check runs for the rest of the review, not just once up front. If the advisor brings up another source mid-review, Claude is told to ask before pulling from it. If a second system's figures get pulled anyway and disagree with the routed system on a material fact, such as a balance or a drift percentage, the skill treats that as a blocking question for the advisor, not a note in the output.